`Couldn't tell whether --bg is a flag or text here, so nothing was started` is the opening of a Claude Code command-line error. It means `--bg` or `--background` sat at a position where Claude Code could not tell whether it was the background flag or text. The command starts nothing and exits with code 1, and the line names `--background` if you typed that form. To start a background session, rerun the command in your shell with the flag first:

```bash
claude --bg --name nightly-audit "<task>"
```